"We redesigned checkout, and I want to see whether people can get through it," says an engineer at an online garden shop. The release is three weeks away, and he asks how many people he must watch and whether there is time.

What he describes is usability testing. The user-research skill of the Design plugin, which Anthropic publishes in its knowledge-work-plugins repository, says that usability testing is best for evaluating a specific design or flow. The checkout is one such flow, so the method matches his question.

The skill puts the sample at 5-8 participants and the time at 1-2 weeks. He can recruit five to eight shoppers, run the test on the new checkout, and finish before the release. The phrase "usability test" is also one of the skill's triggers, so he can use those words when he asks for help with planning.